**Q: This looks contradictory: a domain check in our Compliance API feed says `not_proven`, yet another field says the domain is proven. Which one do I believe?**

Both can be right, because they answer different questions. On a `claude_directory_domain_checked` activity from `GET /v1/compliance/activities`, `result` reports what this one check found. The optional `proven_after_check` field, a boolean or null, says whether the domain name is proven after the check. A domain name that an earlier check proved can stay proven when this check does not find the proof, which gives an abridged record like this:

```json
{
  "type": "claude_directory_domain_checked",
  "result": "not_proven",
  "proven_after_check": true
}
```